The Claude Code extensions for VS Code and JetBrains and local MCP servers are examples of features that members can use without any action from an Owner, yet that Anthropic's Business Associate Agreement (BAA) does not cover. This holds in a Claude Enterprise organization that has the HIPAA configuration applied. Owners should tell members to keep protected health information (PHI) out of every Claude Code and Cowork feature marked both Available and Not covered.